**The Chat and Cowork unified usage line**

Chat and Cowork unified is the line on which usage of the unified Claude experience, the Claude Enterprise merger of Chat and Cowork, is reported. The separate line changes only where usage is filed, not how it is counted or billed. Admins who total Chat and Cowork spend, tokens, or messages should include the unified line in the sum. For headcount, they should use the overall active users count.